**The gaps between repeated POSTs of one Managed Agents webhook event look random in my access log. What schedule is that?**

You are seeing jittered exponential backoff: the wait grows between attempts and has randomness added. For Claude Managed Agents webhooks the delay falls between 5 and 120 seconds, so your code can't count on a fixed interval. Each endpoint gets up to three attempts per event, and the event is dropped without notice if the last one fails.

One kind of failure skips retries completely. A response that triggers auto-disable, which is Anthropic switching your endpoint off, is never retried. A `3xx` is the clear example: redirects are never followed, so the endpoint is disabled on the first attempt and no second POST of that event follows.